**Code review: a TypeScript MCP server that assumes UI support**

*Context:* This change registers tools with UI features on a Model Context Protocol (MCP) server for every client that connects. The comments measure it against SEP-2133, the MCP extensions proposal created 2025-01-21, now Final and kept as a record of the accepted design.

**Comment 1: registration is unconditional.** The UI features come from an extension, meaning an optional addition to core MCP, so some clients will lack it. SEP-2133 says servers SHOULD look at the client's capabilities before offering anything specific to an extension. Please adopt its pattern:

```typescript
const hasUISupport = clientCapabilities?.extensions?.[
  "io.modelcontextprotocol/ui"
]?.mimeTypes?.includes("text/html;profile=mcp-app");

if (hasUISupport) {
  // Register tools with UI features
} else {
  // Register text-only fallback
}
```

**Comment 2: nothing handles a mismatch.** The graceful degradation rule is a MUST. When only one party supports an extension, that party has two permitted responses: go back to core protocol behavior, or, if the extension is mandatory, reject the request with an appropriate error. Here the server is the supporting party, and the diff does neither.

**Comment 3: choose fallback for this case.** SEP-2133 uses this very situation as an example. A server with UI-enhanced tools should still give meaningful text content to clients that lack the UI extension. Its contrasting example is authentication, where a server that requires a particular authentication extension MAY refuse connections from clients without it. Our tools work as text, so the `else` branch needs real text output.

**Comment 4: check what the extension says.** Extensions SHOULD document the fallback behavior they expect, so compare our text path with whatever the UI extension documents.